When several people steer one AI agent in a shared channel, no single person's permissions are the right choice all of the time. Claude Tag, which puts Claude in shared team channels in Slack, handles this by giving Claude accounts of its own that an admin provisions and ties to the workspace or to a particular channel. Anthropic named this arrangement agent identity and describes it as what Claude Tag's access model is founded on.